**`state` is a value to compare, not a key to search with**

`state`, the random value a back end creates when a Sign in with Claude (beta) flow starts, returns on the callback for comparison. Read the expected value from the session of the browser that delivered the callback. Using the callback's `state` as a lookup key lets a forwarded link sign your user in as another person. If `state` or the issuer parameter `iss` is missing or doesn't match, stop and redirect to an error page, which removes the authorization code from the address bar.